**Q: Do I have to write my own retry that downgrades a request once our Priority Tier tokens per minute are used up?**

You don't. When traffic exceeds the capacity your organization committed to, the Claude API serves the overflow at the standard tier automatically. To see which tier a call got, print it, as in this Python SDK example:

```python
client = anthropic.Anthropic()

message = client.messages.create(
    model="claude-opus-4-8",
    max_tokens=1024,
    messages=[{"role": "user", "content": "Summarize this ticket."}],
    service_tier="auto",
)
print(message.usage.service_tier)
```

Overflow requests get the standard tier's best-effort availability. Regular rate limits remain in force too: Priority Tier requests draw on them, and a request that would exceed them is declined. All of this concerns existing commitments, as new ones are no longer sold.